**What secret does our provisioning job need for service accounts?**

*I'm about to request credentials from our security team. The job only has to list Anthropic service accounts, nothing destructive, so I assume an API key is fine for a read?*

It isn't, even for a read. In the Admin API, `/v1/organizations/service_accounts` rejects API keys for `create`, `list` and `archive` alike. That holds through raw HTTP, `client.beta.organization.service_accounts` in the Python SDK, and `ant beta:organization:service-accounts` in the CLI.

Ask for a way to get an `org:admin` OAuth token, which is sent as `authorization: Bearer` and read from `ANTHROPIC_AUTH_TOKEN`. For an automated job, the route is a federation rule with `oauth_scope: org:admin` that targets a service account whose `organization_role` is `admin`; a human must create that rule in the Claude Console. When both credential variables are set, the SDK and CLI use `ANTHROPIC_API_KEY`, so leave it unset.